**Which spreadsheet rows become TRES contacts**

An address the user left unnamed has not been identified yet, so there is nothing to import for it, and a name with no address has nothing to label. Rows of either kind are dropped. The remaining rows have stray whitespace removed from name, address and tag, and a tag cell like `Exchange, Custodian` becomes two trimmed tags, with any empty pieces discarded. This cleanup is the validation step of tres-import-contacts in the TRES Finance plugin for Claude Code.